**We're moving from one in-process worker to a separate sandbox for each session. Does the session secret still get picked up on its own?**

No, forwarding it becomes your job. In Claude Managed Agents self-hosted sandboxes, Anthropic issues a per-session `secret` on each claimed work item. It posts the session's events and accesses the session's memory stores. An in-process worker takes it straight from the work item.

In the sandbox-per-session pattern, you have two options. Forward the secret into the sandbox as `ANTHROPIC_WORK_SECRET`, which `EnvironmentWorker`'s `.handle_item()` / `.handleItem()` / `.HandleItem()` falls back to when servicing an already-claimed item. Or pass it explicitly: `work_secret=` in Python, `workSecret` in TypeScript, `WorkSecret` in Go. Either way, only the sandbox serving that session should receive it.